"It made up our refund policy," a bike shop owner complains after asking Claude to draft a reply to an unhappy customer. She feels the assistant tried to fool her.

Deception is the natural suspicion, but the usual cause is more ordinary. When a large language model (LLM) such as Claude produces incorrect information, it is usually a side-effect of context that is missing, incorrect or low in quality. Context is the material in the current conversation, and her policy was not in it.

Her shop's rules are a question Claude can't answer from training alone. The remedy is to add the relevant context to the request, in this case by pasting the actual policy text alongside the customer's message. Supplying that material can make the task noticeably easier for the model. She should paste the correct version, since incorrect context also leads to errors.